**Q: What's the difference between `stopped` and `error` when a workflow run ends? And does `stopped` mean the agent did it?**

Not necessarily. On the `workflow_run.status_ended` event in Claude Managed Agents (beta), `result.type: "stopped"` is used both when the agent stopped the run and when the session was archived. The event doesn't say which of the two happened.

`error` means the run couldn't finish. It's the only result that carries details, and they're nested in `result.error`, because the event has no top-level `error` field. The two `result` values have these shapes:

```json
{"type": "stopped"}
```

```
{"type": "error", "error": {"type": ..., "message": ...}}
```

Read `result.error` only after confirming that `result.type` is `error`.